# Worked example: reading adoption rates in one summary entry

An administrator on a Claude Enterprise plan calls the Claude API's Get Activity Summaries endpoint, `GET /v1/organizations/analytics/summaries`, with a `read:analytics` key. Below is one abridged `AnalyticsSingleDayActivitySummary` entry with illustrative numbers.

```json
{
  "starting_at": "2026-01-15T00:00:00Z",
  "ending_at": "2026-01-16T00:00:00Z",
  "assigned_seat_count": 400,
  "pending_invite_count": 12,
  "daily_active_user_count": 120,
  "weekly_active_user_count": 220,
  "monthly_active_user_count": 300,
  "daily_adoption_rate": 30,
  "weekly_adoption_rate": 55,
  "monthly_adoption_rate": 75
}
```

The two RFC 3339 timestamps bound the aggregation period at UTC midnight. The start is inclusive and the end is exclusive, so this entry describes January 15.

For these three counts, an active user is one with token consumption. On the day itself 120 users consumed tokens (daily active users, DAU), 220 did so in the 7-day rolling window (WAU), and 300 in the 30-day rolling window (MAU). The organization has 400 seats currently assigned to members, and 12 invitations to join are still pending.

Each adoption rate is the percentage of assigned seats with activity:

- Daily: `DAU / assigned_seat_count * 100` = 120 / 400 * 100 = 30
- Weekly: `WAU / assigned_seat_count * 100` = 220 / 400 * 100 = 55
- Monthly: `MAU / assigned_seat_count * 100` = 300 / 400 * 100 = 75

The 12 pending invitations appear in none of these formulas.

Had the administrator scoped the request to an RBAC (role-based access control) group, the seat count, the invite count and all three rates would be null. Seat and invite figures are org-wide, seat assignment has no per-group analogue, and the rates are derived from it.